Patents recalled from a model's own knowledge are not search results and must not be presented as if they were. That rule applies when a freedom-to-operate triage runs with no patent search integration connected, meaning no Solve Intelligence and no patent-research MCP such as Google Patents Public Datasets or a PatSnap export. In that situation Claude is instructed to state the absence explicitly. Both instructions are part of the search step in `fto-triage`, a skill from Anthropic's claude-for-legal ip-legal plugin.